**How do I generate a Verification Portal link in Python?**

*Have a user profile ID for my end customer. Need the Claude API call that makes their enrollment link. Python SDK.*

Call `POST /v1/user_profiles/{id}/action_urls`. The user profile's ID goes in the path, and the body sets `action.type` to `enroll_end_user`. With the Anthropic Python SDK:

```python
client = anthropic.Anthropic()

action_url = client.user_profiles.action_urls.create(
    "uprof_011CZkZCu8hGbp5mYRQgUmz9",
    action={"type": "enroll_end_user"},
)

print(action_url.url)
```

The value in `action_url.url` is what you give the end customer so they can link the profile to their Anthropic organization in the Verification Portal. Claude Platform on AWS uses a different endpoint, `POST /v1/user_profiles/{id}/enrollment_url`, and `action_urls` is not available on Microsoft Foundry.